**Limits on `starting_at` and the request span**

`starting_at` has two lower bounds in Claude Platform's Usage and Cost Analytics API (beta): it must be on or after January 1, 2026, and within the last 456 days. One request can span 31 days at most. If `ending_at` is omitted, it defaults to 31 days after `starting_at` or the current time, whichever is earlier; it can't be omitted when `time_bucket_width` is set. Grouping by claude.ai project or project tag brings its own limits on the range, the time bucket, and `ending_at`.